A people operations lead at a small software company looks after the program through which coworkers thank each other and earn rewards. The company runs that program on Bonusly, and she has recently started doing some of her work in Claude Code. She wonders whether anything connects the two.

The Claude plugin marketplace has an entry for this: the Bonusly plugin. Its listing describes it as "Bonusly recognition, rewards, and reporting tools for Claude Code," so it covers three areas: recognizing people, rewarding them, and reporting. The listing also carries the label "Anthropic verified." Because the plugin is built for Claude Code, it fits the tool she already has open. She can find the listing at https://claude.com/marketplace/plugins/bonusly.